# Field Reference: The `model` Config Object in Claude Managed Agents

An agent in Claude Managed Agents (beta) receives its model through the `model` parameter at creation. A bare string such as `model="claude-opus-5-6"` is the short form and runs at `standard` speed. The long form is an object holding `id` plus any of the three fields below.

## `effort`

This field sets the effort level, one of `low`, `medium`, `high`, `xhigh` or `max`. It can be written as a plain string or wrapped as `{type: "<level>"}`. Both Python values here are accepted:

```python
{"id": "claude-opus-5-6", "effort": "high"}
{"id": "claude-opus-5-6", "effort": {"type": "high"}}
```

## `inference_geo`

Two values are allowed, `"us"` and `"global"`. The field pins which geography serves the agent's model requests. It also takes effect inside a per-session `model` override, which is a model setting supplied for a single session.

```python
{"id": "claude-opus-5-6", "inference_geo": "us"}
```

## `speed`

Setting `"fast"` turns on fast mode, and support depends on both model and platform.

```python
{"id": "claude-opus-5-5", "speed": "fast"}
```

| Model | `speed: "fast"` in Managed Agents |
| --- | --- |
| Claude Opus 5.5 | Works on the Claude API and on Claude Models on Google Cloud (Anthropic managed) |
| Claude Opus 5 | Works on the Claude API only |
| Opus 4.8 | Removed; returns an error |
| Opus 4.7 | Removed; returns an error |

The table describes Managed Agents only. Messages API requests and other platforms need a separate check of fast mode availability.